**Q: Can my university kick me off Claude for Education?**

Yes. Your access to the Claude for Education account can be removed by a Primary Owner if necessary. The Primary Owner is the role that your university's organization designates to manage Claude for Education accounts and all the data associated with them, and removing a user's access is one of the things that role is able to do. Your account exists under your university's Claude for Education partnership with Anthropic, and its use is governed by the agreement between those two parties. If you have questions about your own access, your university's administrator or administrators are the people to contact.